**Claude Code v2.1.317 and incomplete MCP task answers**

Claude Code v2.1.317 marks a change in how strictly task answers from Model Context Protocol (MCP) servers are read. From that version on, Claude Code accepts an answer that omits `createdAt`, `lastUpdatedAt`, or `ttlMs`, or that sets `pollIntervalMs` to `null`. Before v2.1.317, the same answers failed the tool call with the `Unsupported result type` error. A server that needs to work with those earlier versions should send all three fields, which the tasks extension requires, and should send `pollIntervalMs` as a number or leave it out.